"DSAR process" is the section of the practice profile template in Anthropic's privacy-legal plugin (claude-for-legal repository) devoted to data subject access requests. It records the rough monthly volume, the handler, every system where user data lives (such as prod DB, analytics, support tickets and backups), the identity verification method, and the internal response SLA. Before committing to that SLA, the template says to research the applicable regulatory deadlines for each regime in the company's regulatory footprint and to cite primary sources.